To get a thorough review of a pull request rather than a narrow one, a user lists multiple concerns in one message: test coverage, silent failures, the accuracy of code comments, any new types, and general code review. All the agents relevant to those concerns are then triggered, and they analyze different aspects of the PR. This usage pattern, called comprehensive PR review, is described in the README of Anthropic's PR Review Toolkit plugin.